A lab's IT technician looks after Ubuntu, Fedora and Arch machines and wants a record of which packages the Claude Science desktop app needs on each. The app has closed: standalone access ended December 16, 2026 (January 8, 2027 for Enterprise), and it's no longer offered for download.

Its Linux sandbox depends on bubblewrap 0.8.0 or later and socat, installed with administrator access:

```bash
# Ubuntu or Debian
sudo apt-get update && sudo apt-get install -y curl bubblewrap socat
# Fedora or RHEL
sudo dnf install -y curl bubblewrap socat
# Arch
sudo pacman -S curl bubblewrap socat
```

A successful install doesn't prove that the version is right. Ubuntu 24.04's repositories carry a new enough bubblewrap, and Ubuntu 22.04's don't. On any distribution, the technician confirms the installed version is 0.8.0 or later before starting Claude Science:

```bash
/usr/bin/bwrap --version
```